Administrators of a Claude Desktop deployment sometimes need an audit record of changes such as saves of the Claude Desktop configuration or permission policies, role changes for members, and Claude sign-ins. Such a record exists starting from the moment the Primary Owner turns on the **Compliance API** switch, an action that also begins recording in all other organizations sharing the same parent organization. The place that holds this audit record is the Compliance API's Activity Feed.